**The `view` query parameter on Retrieve a Memory Version**

`view` is an optional query parameter of type `BetaManagedAgentsMemoryView` on the Retrieve a Memory Version endpoint, part of the beta Claude API on Amazon Bedrock. It controls whether a `memory` or `memory_version` in the response includes its `content`. The default depends on the kind of operation: `full` on retrieve operations, and `basic` on list, create, and update operations. Retrieve a Memory Version fetches one entry from a memory's change history, so a request to it that leaves out `view` uses `full`.